**Q: How is finding things across the whole app meant to work in Canopy?**

Canopy, the JIRA-like app specified in Anthropic's archived `anthropics/riv2025-long-horizon-coding-agent-demo` repository, has a global search modal that opens with Cmd+K. According to the build plan, it searches as you type, debounced at 200ms. Results are grouped into Issues, Projects and People, and matched text is highlighted. You can navigate results by keyboard, pressing Enter to select and Escape to close.

For more precise queries, advanced search provides a JQL-like query input, a syntax help tooltip, an option to save the query as a filter, and a list of recent searches.